**Order of operations in an always-allow Inference hooks handler**

*Save first, respond second is my habit for webhooks. Same here for an archive that never denies?*

Reverse it: send the allow verdict, then persist. Enforcement adds your server's round trip to every governed request in the Claude Enterprise organization, and answering before you write keeps your round trip out of the user's critical path. In Python:

```python
def do_POST(self):
    frame = self.rfile.read(int(self.headers.get("Content-Length", 0)))
    verdict = b'{"action": "allow"}'
    self.send_response(200)
    self.send_header("Content-Type", "application/json")
    self.send_header("Content-Length", str(len(verdict)))
    self.end_headers()
    self.wfile.write(verdict)
    save_frame(frame)  # your own storage function
```

Here `frame` is the request body, and transcripts can be megabytes. This handler accepts unsigned requests, so add signature verification before you enforce.